Audio editors at a podcast network attach long show-notes PDFs to Claude, and a manager asks the developer to let oversized ones through instead of rejecting them.

In Claude Enterprise's Inference hooks, where an AI security server approves or denies uploads through file checks (beta), **Files over the limit** under **Check files** decides this, and it saves right away. **Block (default)** refuses a covered file above **Largest file size (MB)**, except in shadow mode (verdicts block nothing), outside the rollout percentage, or in cases that a file check doesn't cover. **Allow with no check** grants the manager's request, but the file passes with no file frame, the message that describes an upload to the server. The server never judges it, and any member can skip the check by making a file larger than the limit.